Default effort in the Claude Messages API is `high` for every model that supports the parameter, with four exceptions. Claude Opus 5.6, Claude Opus 5.5, Claude Sonnet 5.6 and Claude Haiku 5.5 default to `medium`. Effort is the setting for how many tokens Claude spends on a response, and the default is the level that applies when a request has no `output_config.effort` value.